Under Enterprise Frontier Safeguards (beta), a bucket in your own cloud account is selected or attached for each workspace that should use it. An organization that wants this customer-owned storage to be mandatory whenever a newly created workspace keeps Sealed Safety Data can make it a requirement. The tool for doing so is a policy for new workspaces.